**Q: Our rules get enforced only when a reviewer happens to catch something. How does governance work when an agent is the one making changes?**

Uneven enforcement is typical of the traditional software development lifecycle (SDLC), where governance occurs in review cycles, often inconsistently. Claude Academy's AI-native SDLC playbook moves it earlier: in the Deploy stage, governance is enforced as the AI acts, and hooks serve as the approval gates. The rule applies at the time of the agent's action instead of depending on a later review round. The play that covers this is named "Hooks as approval gates." It belongs to the Deploy stage and has no prerequisites, so a team can take it on without completing another play first.